At the moment a case starts in an eval of a Claude application, the harness should be able to answer no to each of these questions. Are there files or rows from an earlier trial? Does git history from one remain? Have environment variables or cached results carried over? When every (case, rep), meaning each repetition of each case, starts with none of them present, the eval has clean, isolated state per trial.